**The orchestrator strategy**

The orchestrator strategy is one of two multimodel shapes Anthropic measured for Claude Platform, the other being the advisor. It applies when a job exceeds one context window. The work is divided into parts, and those parts are handed to lower-cost models. Like other multimodel architectures, it is a tradeoff lever, one that exchanges cost for intelligence, and its range of use is narrower than that of prompt caching.